An auditor sorting findings for a Claude application's eval might be tempted to file an inconsistent grader under minor noise. That placement is too low. A grader whose verdicts are not repeatable falls in the category likely to make the eval's numbers actively misleading, next to infrastructure errors scored as failures and gold answers derived from a compared model. The defect is called a non-deterministic judge, and the audit report should lead with it rather than mention it late.